**Design plugin in Cowork: which slash command does what?**

*Need feedback on one screen today and a cleanup of our component library docs later. Same command?*

Those are two different commands in the Design plugin for Claude Cowork.

- `/design-critique` suits today's job. It gives structured design feedback on a screen's usability, hierarchy and consistency, and it arrives already set up for that kind of review.
- `/design-system` suits the later job. It audits, documents or extends your design system.

Both come with the Design plugin, so you need the plugin added to use them. If your admin manages plugins, it may not be available to you yet.